Two features of a used-bookstore app call Claude from TypeScript. One writes a blurb for each newly arrived book, sending that book's excerpt a single time. The other answers shoppers' questions against the same long store catalog all day. The owner asks her developer which feature could get cheaper by having Claude reuse text.

On the Claude API that means prompt caching, which saves nothing on the first request. That request is billed at full cost, and savings come only from subsequent requests that reuse the cached context. An excerpt sent once never reaches a second request, so the blurb feature gains nothing from caching it. The catalog feature is the candidate:

```typescript
const response = await client.messages.create({
  model: "claude-opus-5-6",
  max_tokens: 16000,
  cache_control: { type: "ephemeral" },
  system: catalogText,
  messages: [{ role: "user", content: shopperQuestion }],
});
```

Even here, the opening request pays full price, and the discount on later ones applies to the cached portion.